**A chess tutor breaks after a model upgrade**

A developer runs a chess coaching app that has Claude reason about a board position before explaining the best move. After she switches the app to a newer model, every Claude API request fails. The request body still contains `thinking: {"type": "enabled"}`, the setting for extended thinking.

Claude 4.7 and later models don't support extended thinking. They answer that setting with a 400 `invalid_request_error`:

```text
"thinking.type.enabled" is not supported for this model. Use "thinking.type.adaptive" and "output_config.effort" to control thinking behavior.
```

The replacement is adaptive thinking. She changes the thinking type in the request:

```json
{
  "thinking": {"type": "adaptive"}
}
```

As the message says, thinking behavior on these models is then controlled through the adaptive type together with `output_config.effort`, the effort level of the request.